**Q: I'm new to the Litigation Counsel plugin in claude-for-legal. Once I get past the header of a matter briefing, what sections should I expect to see?**

The body of the `matter-briefing` template in the litigation-legal plugin has eight sections, in this order:

1. A one-paragraph summary of current posture, which names the pivot fact if one is captured.
2. What's changed recently.
3. What's next, split into the immediate deadline, upcoming milestones and decisions pending.
4. Exposure.
5. Internal owners.
6. Risk re-assessment check.
7. Open questions.
8. "For the conversation".

The eighth section is conditional. It is included when you state a purpose for the briefing, such as a call with outside counsel, and it is left out otherwise.